Early in a session, Omar, a commercial contracts manager, says he would like a certain community skill installed. Some messages later the installer stops and asks for confirmation, and he wonders why his earlier remark did not count.

In the Legal Builder Hub plugin, from Anthropic's `claude-for-legal` repository, the installer is designed to write nothing to disk without a fresh typed `yes`. Approval is not inferred from earlier messages. Installed community skills run with Omar's access to client data, matter files and his team's playbook, so each install is treated as a trust decision. He types `yes` when asked, after seeing the skill.

For defense in depth, the installer also recommends running the fetch and analysis in a read-only subagent. Under that arrangement, Write capabilities become available only after approval has been given.